Grace is writing a logging step for her company's gateway and wants each line to show which organization and which Claude agent made the call. She needs to split one long identifier reliably.

That identifier is the `sub` claim of the identity token that Claude Tag presents through Federated agent access. It names one agent in one organization:

```text
wimse://identity.anthropic.com/org/<your organization ID>/agent/<agent ID>
```

The `wimse://` form follows the IETF WIMSE working group's workload identifier specification. The organization ID starts with `org_` and the agent ID starts with `cagt_`. Both use only letters, digits, `_`, and `-`, so neither can contain `/` or `:`. Grace can take the segment after `/org/` as the organization ID and the part after `/agent/` as the agent ID, knowing that no slash appears inside either.